Changing any one of `temperature`, `top_p`, or `top_k` from its default can make Claude's text watermark unreliable on certain models. The watermark is the invisible, machine-readable signal woven into generated text, and under non-default values detection may not find it. Six models carry this caveat: Claude Haiku 4.5, Claude Sonnet 4.5 and Sonnet 4.6, and Claude Opus 3, Opus 4.5 and Opus 4.6. An empty detection result on their output is no evidence that the text wasn't AI-generated.